**Q: I need the page's structure from the Claude Messages API browser toolset so later actions can target elements. What returns that, and what about very large pages?**

The `read_page` tool returns a structured accessibility tree of the page. The tree includes element references like [ref_7], which can serve as targets in later actions. Passing `ref` restricts the read to the subtree rooted at that element. Output is capped at 50,000 characters, and when a read exceeds the cap, you should narrow it with `ref` or a smaller `depth` (the maximum tree depth, default 15). This input applies both:

```json
{"ref": "ref_7", "depth": 5}
```